Entries in `input_examples`, an optional array of example input objects on a Claude API tool definition, act as patterns for well-formed tool calls. Claude can read three things from those patterns. The first is when an optional parameter should be included. The second is what format a value should take, such as `"San Francisco, CA"` for a location. The third is how a complex input is structured, for instance one with nested objects. Each entry must be valid according to the tool's `input_schema`.